**How to start a path C2 build in Fusion with rfq-to-quote**

Path C2 of the rfq-to-quote skill (Claude for Manufacturing plugin) builds an estimating model from a customer's drawing through the Fusion connector. These are the opening moves the skill gives Claude.

1. **Read the adapter reference first.** The file `design-space-explore/reference/cad-adapter.md` holds the create-from-scratch calls and the connector behaviors that lose calls or plant foreign geometry.

2. **Observe the connector rules.** Each script defines `run(context)` and prints what it needs back. Inspection calls are marked `readOnly: true`. A call should stay under about 25 seconds, and the Design workspace must be active on every one. Fusion has to be open with the document active, since no file-only path exists.

3. **Create a new document.** Name it for the inquiry, line, part and revision. Do this even if the open document is empty, because that document is the user's. Never build in a customer file or an existing model.

4. **Run the first integrity check.** List bodies and sketches, read-only. A fresh document lists none. If anything appears, the add-in is replaying an earlier script, so stop and ask the user to restart Fusion.

5. **Define the stock.** Take material, form and size as the drawing or its material spec states them. Compare the part envelope plus the cleanup allowance against the stock, and record the allowance's source. Flag a part that fits only without cleanup.

The integrity check has a second half that runs once the features are built. Every new body and sketch must be, by name, one that this step created. Anything else is foreign geometry, and the step fails for that line. Both lists are recorded, and the user is told to restart Fusion.